# Tutorial: Identifying Claude Messages API Errors in Python, Streaming Included

An error handler for `POST /v1/messages` needs a reliable name for each failure. Specific codes live in the response body at `error.details.error_code`, and any method can return the general HTTP errors as well. This plain Python helper works on an error already parsed into a dictionary:

```python
def identify(payload):
    error = payload["error"]
    details = error.get("details") or {}
    return details.get("error_code") or error.get("type")
```

The fallback to `error.type` matters for streaming. If the API rejects a streaming request before the stream starts, the error comes with its HTTP status. Once streaming has begun the status is already 200, and a later error arrives through the stream without a status. The rule for that case is the helper's rule: take `error.details.error_code` if it exists, otherwise `error.type`.

With a name in hand, errors that share HTTP 400 can be routed differently.

**Waiting helps.** `thread_continue_in_flight` means another request is still continuing a Thread from the same `previous_message_id`, the field naming the response being continued. After that request completes, continue from its response `id`. Replaying the full conversation with `thread: {"type": "create"}` is the other option.

**The request must change.** `thread_unsupported_request` means `thread` was combined with a request field or organization setting that Threads do not support, named in `unsupported` when that field is present. Send the full conversation without `thread`, or change the field.

**The encoding is at fault.** `request_body_encoding_unsupported` says the `Content-Encoding` is not supported, while `request_body_encoding_invalid` says the body is not valid for the `Content-Encoding` given.